**Claude's workspace settings persist after the Terraform resource is gone**

If Terraform set `enabled = true` for Claude on a Slack workspace and the resource is later destroyed, that stored setting remains, along with the rest of the workspace's Claude Tag settings and the workspace itself. Destroying the resource is therefore not a way to reset or remove a workspace. This behavior applies to Claude Enterprise organizations using the beta Claude Tag API through the Terraform resource `anthropic_beta_claude_tag_slack_workspace`.